**Exercise set: extend a Python spend limit listing**

This program uses the Python SDK against the Claude Enterprise Spend Limits API. It reads an Enterprise Admin API key with the `read:spend_limits` scope from `ANTHROPIC_API_KEY`.

```python
client = anthropic.Anthropic()

effective_limits = client.beta.organization.spend_limits.effective.list(limit=20)

for effective_limit in effective_limits:
    scope = effective_limit.scope
    if scope.type == "user":
        amount = effective_limit.amount or "unlimited"
        print(f"{scope.user_id}: {effective_limit.period_to_date_spend} of {amount}")
```

**1. Which endpoint does it call, and what comes back?**
It calls `GET /v1/organizations/spend_limits/effective`. The response object has a `data` array with one row per current member, plus a `next_page` cursor such as `"page_..."`.

**2. It prints `user_01AbCdEfGh: 31402.5 of 50000`. Interpret the line, given `"currency": "USD"`, `"period": "monthly"` and `source` `{"type": "seat_tier", "seat_tier": "enterprise_standard"}`.**
The member has spent about $314.03 this month against a $500.00 limit that comes from their seat tier. The row's `spend_limit_id`, for example `spl_01XyZaBcDeFgHiJkLmNoPq`, refers to the configured limit.

**3. Convert the spend to dollars.**
Monetary fields are strings in minor currency units (cents for USD), and binary floating-point should be avoided for large values:

```python
from decimal import Decimal

dollars = Decimal(effective_limit.period_to_date_spend) / 100
```

**4. A manager wants names. Is a second lookup needed?**
No. Besides `scope`, every row has an `actor` object with `type: "user_actor"`, `user_id`, `name`, `email_address` and `deleted`.